**`CLAUDE_CODE_GOOGLE_CREDENTIAL_HOSTS`**

`CLAUDE_CODE_GOOGLE_CREDENTIAL_HOSTS` lists the hosts, besides Google's own, that Claude Code accepts in your Google Cloud credential file. The value is comma-separated, with each entry written as `host` or `host:port`. Add a host only when it is your company's token service. Set the variable in the environment that starts Claude Code or in endpoint-managed settings. Claude Code v2.1.341 or later is required. With placeholder hostnames:

```bash
export CLAUDE_CODE_GOOGLE_CREDENTIAL_HOSTS="tokens.example.com,auth.example.com:8443"
claude
```